**Q: I blocked a tool for a role, but it still looks switched on in the Claude iPhone app. Did the block skip mobile?**

The block is in force; only the display lags. In Claude Mobile on iOS and Android, a connector tool blocked by Enterprise connector permissions is stripped from Claude's view, and any call to it is rejected. Until interface updates ship, the tool may still look active in the mobile connector settings screen, but it can't be used. Enforcement happens on Anthropic's servers rather than in the app's interface, so the appearance of the setting doesn't change the outcome. Remember that custom-role connector permissions apply only to members whose role is set to "Custom."